Rafael inherited a sprawling monorepo and needs to find every place where an old logging helper is used, then update those files. He expects a slow job and a conversation buried under search output, so he has considered opening several sessions by hand to divide the work.

Claude Code can divide it for him with subagents, which are specialized agents that Claude spins up to work in parallel without cluttering the main conversation. They suit large jobs such as multi-file refactors and broad codebase searches. Claude often starts them on its own, which explains why some big tasks finish sooner than expected. Rafael only has to describe the full search and update in one request. If this kind of sweep becomes a repeat workflow for him, he can also define his own custom subagents.